Dragging a screenshot into the claude.ai chat window, adding a photo to a **User** message block in the Claude Console's Playground, and including a picture in a Claude API request all do the same basic job: they put an image in front of Claude. On claude.ai, the ordinary file upload works as an alternative to drag and drop. The capability behind all of these actions is called vision, and its status is stable.